**Five event types under `span`**

`span` is one of the namespaces in the dot notation that Claude Managed Agents uses for event types. It contains two groups. `span.model_request_start` and `span.model_request_end` mark that model inference started and completed. `span.outcome_evaluation_start`, `span.outcome_evaluation_ongoing` and `span.outcome_evaluation_end` report grader progress in outcome-oriented sessions, the rubric-graded iterate loops that a client starts with `user.define_outcome`.